A plan price change affects subscriber lines, so a demo carrier in Anthropic's commerce-agents repository makes every staged price move say how many lines it would touch, and applies the move from its preview card. The same surface reports churn and breaks out the subscriber base plan by plan. These capabilities belong to the merchant portal of the telecom example, ACME Mobile, found at `examples/telecom` in anthropics/commerce-agents.